**Structured stop information for Go callers**

Go programs that want structured details about how a message response stopped can read them once they use release 1.29.0 or newer of `anthropic-sdk-go`. That Anthropic Go SDK release, dated 2026-04-01, placed the information on message responses under the name `stop_details`. Builds of the SDK older than 1.29.0 predate the field.